**Q: What goes in `type` and `skill_id` for skill entries in a Claude Messages request?**

That depends on who made the skill. Each entry in the `skills` list of the `container` parameter names a type, an ID and a version, as the Claude Cookbook custom skills tutorial (October 15, 2025) shows with `client.beta.messages.create` in the Python SDK.

For a skill that you uploaded, set `"type": "custom"` and use the ID returned by `client.skills.create`, not the display name:

```python
{"type": "custom", "skill_id": skill.id, "version": "latest"}
```

For a skill pre-built by Anthropic, set `"type": "anthropic"` and use its short ID, such as `"pptx"` for PowerPoint:

```python
{"type": "anthropic", "skill_id": "pptx", "version": "latest"}
```

Both kinds accept `"version": "latest"`, and both can sit in the same list.